**I assumed I should wait for a new tab to settle and report its final address. Wrong?**

For the `new_tab` result itself, yes. With Claude's browser use tool (`browser_toolset_20260801`), your executor returns a `browser_state` block listing open tabs, and the API uses the entry marked `active: true` to fill in this template:

```text
Created new tab with tab_id: {tab_id}, URL: {url}. It is now the current tab.
```

That entry should hold the address at which the tab was opened, not one it redirects to afterward. A tab `tab-3` opened at `about:blank` therefore produces `Created new tab with tab_id: tab-3, URL: about:blank. It is now the current tab.` The redirect target isn't lost, because later results report the URL the tab has at that later moment.